A software tester at a company that ships a desktop accounting program spends hours opening folders, launching the app and clicking through the same screens after every build. He wants an AI agent to handle some of that routine, but a language model by itself has no way to reach his Windows machine.

Windows-MCP is an open-source project built for this gap. It runs as an MCP server, meaning a server that supplies tools to an AI agent, and it connects large language models (LLMs) with the Windows OS. Through it, agents can perform tasks such as file navigation, application control, UI interaction and QA testing. Those four cover much of the tester's routine: finding the build on disk, starting the program, working through its screens and checking how it behaves.